**Q: Docs and code disagree about an option. What does Claude Security's config audit do with that?**

It records the mismatch right away. While inventorying a program's runtime configuration in step 1, the Configuration Interaction Audit in the Claude Security plugin for Claude Code (stage 3 of the attack-surface-analysis skill) tells Claude to note doc-vs-code mismatches immediately. Three kinds are named: undocumented options, options that the program accepts but never reads, and documented defaults that are wrong. The inventory itself is built from the program's parsers, such as option registries and CLI flag tables, while documentation is used as a source of claims about intent.